A tool call in a Claude response may be incomplete when the response stopped for some reason other than `tool_use`. For that reason a hand-written loop in Go checks why the response ended before executing anything. It resumes a paused turn, breaks on any other stop, and runs tools in one case only, which the Anthropic Go SDK names `anthropic.StopReasonToolUse`.

```go
if resp.StopReason == anthropic.StopReasonPauseTurn {
    continue // server-side tool hit its iteration limit: re-send
}
if resp.StopReason != anthropic.StopReasonToolUse {
    break
}
// run tools here
```